The co-owner of a music-lesson booking company likes to read every agreement before anyone clicks through it. Her developer is about to add login with Claude accounts, so she asks which document is involved and who it binds.

The terms for signing in with Claude are the Linked Identity Terms, published at https://www.anthropic.com/legal/linked-identity-terms. They come up while the OAuth app is being created on the **OAuth apps** page of the Claude Console. After entering the app name, redirect URI, and other values, the developer selects a checkbox to accept them.

He accepts on behalf of the organization, so the co-owner should read them before he starts the form. Signing in with Claude is also a Beta Service, provided under the company's agreement with Anthropic, such as the Commercial Terms of Service, and the Service Specific Terms.